**Following One Break from Detection to the Morning Desk**

This walkthrough traces a single overnight reconciliation break through the setup that Anthropic describes in its guide "The AI Investment Firm". A break is a position, trade or cash item that did not match when records were reconciled.

**Step 1: The agent looks back.** With a break in hand, the agent first checks how similar breaks were resolved before.

**Step 2: A case is opened.** The guide has the agent open a case for each break.

**Step 3: The follow-up is drafted.** The agent then writes a draft of the follow-up for that break.

**Step 4: The break appears in the pre-market brief.** Before market open, Claude drafts a brief for the team that runs to one page and is ready by the time the desk arrives. It covers overnight breaks, fails, margin calls and escalations, and it includes the follow-up for each break. The break from this example shows up there along with its follow-up.

**Step 5: People take what needs judgment.** If this break calls for judgment, it is the kind of item the operations team works through itself.

The last step matches the outcome Anthropic states for middle-office operations as a whole: "The operations team works through the breaks that need judgment, while agents handle routine work like inbox triage and statement checks."